**Can my handler pass the arguments from Claude's text editor calls straight to my file-writing code?**

Put validation in between. An implementation of the Claude API's text editor tool (`str_replace_based_edit_tool`) should validate all inputs, and the purpose is to prevent unintended changes to files. The tool has access to your local filesystem, and your application is what turns a tool call into an actual write.

"All inputs" covers whatever arrives in the `input` object of the `tool_use` block. Every call has `command` and `path`. Beyond those, `str_replace` brings `old_str` and `new_str`, `create` brings `file_text`, `insert` brings `insert_line` and `insert_text`, and `view` can include an optional `view_range`. Check the values for the command at hand before your code acts on them.